**Dialing effort up for one hard question without losing the cache**

*Long support conversations on the Claude API, heavy prompt caching. Most turns are easy, but occasionally one needs deeper reasoning. I thought effort was separate from the prompt, so can I bump it for that turn?*

Not the top-level one, if you want to protect cache hits. The top-level effort and `thinking.type` are both part of the prompt that gets cached, so changing either can make cached content stop matching, even when your messages are untouched. Keep both the same for the whole conversation.

Per-message effort is the tool for your situation. It lets you change effort partway through a conversation and keep the cache, so the hard turn gets more reasoning while the top-level settings stay fixed.